**Cache read on Claude Haiku 5.5: 10% of base input**

A cache read, meaning prompt tokens served from the prompt cache, costs $0.01 per million tokens on Claude Haiku 5.5 for prompts up to 100,000 tokens and $0.05 per million for longer prompts. Both equal 10% of the matching base input price. Other models use other shares: 5% on Claude Opus 5.6, Claude Opus 5.5, Claude Sonnet 5.6, and Claude Sonnet 5.5, and 2.5% on Claude Fable 5.2, Claude Mythos 5.2, Claude Fable 5.1, and Claude Mythos 5.1.